**What the Claude for Government Compliance API returns and leaves out**

The Compliance API in Claude for Government is a read-only HTTP endpoint that returns governance and audit events only. Its feed covers administrative activity such as sign-ins, role changes, key creations, and seat assignments. Conversation content is not part of it, files are not part of it, and neither is anything your users type into Claude.